A regional theatre's staff portal nudges employees to ask again, three months after a tool request in Claude Enterprise was turned down. Some nudges point to tools that nobody may request any more.

The portal reads `admin_connector_request_resolved` activities from the Compliance API's Activity Feed and treats `decision` `dismissed` as a plain refusal. That value has two causes: a key or an owner denied the request, or a block was set. The activity doesn't say which.

Before sending a nudge, the portal should read the connectors that the organization has blocked from requests. While the Compliance API is on, a Compliance Access Key with `read:compliance_org_data` can do that:

```bash
curl --fail-with-body -sS \
  "https://api.anthropic.com/v1/organizations/connector_request_blocks" \
  -H "x-api-key: $ANTHROPIC_COMPLIANCE_ACCESS_KEY" \
  -H "anthropic-version: 2026-10-21" \
  -H "anthropic-beta: ce-connectors-2026-09-16"
```

This Connectors API endpoint is in beta for Claude Enterprise and unavailable to organizations with HIPAA readiness enabled.